`tool_choice` set to type `auto` is the recommended setting for tool use on Claude Opus 5.5 (`claude-opus-5-5`), paired with strict tool use. When the model launched on September 22, 2026, the types `any` and `tool`, which force tool use, both returned a 400 error. Claude Fable 5.1 already had the same restriction, so code adapted for that model's `tool_choice` limits follows the same pattern on Claude Opus 5.5.